A test engineer knows she has to change one configuration file to get a Claude Code plugin working on her Windows workstation. She searches her home folder for a directory named after the plugin and comes up empty.

The plugin is Ralph Loop, but its README gives the cached folder's name as `ralph-wiggum`, after the Ralph Wiggum technique that the plugin implements. The location it lists is:

```
~/.claude/plugins/cache/claude-plugins-official/ralph-wiggum/<hash>/hooks/hooks.json
```

In that path, `<hash>` is a placeholder for a folder name. This cached `hooks.json` is the file to edit when the Stop hook, the bash script that blocks Claude's exit and repeats the prompt, fails because `bash` resolves to WSL bash instead of Git Bash. Once she finds the file, she sets its command to use Git Bash:

```json
"command": "\"C:/Program Files/Git/bin/bash.exe\" ${CLAUDE_PLUGIN_ROOT}/hooks/stop-hook.sh"
```